**Switching an image request from encoded data to a link**

Once a picture is reachable at a web address, a Claude Messages API request can reference it and stop carrying it. The version that carries the encoded image has three fields: `"type": "base64"`, `"media_type": "image/jpeg"`, and `"data"` with the encoded string. The referencing version in Anthropic's example omits `media_type` and `data` and adds the address. That form is the `url` source type, shown here inside its image block:

```python
{
    "type": "image",
    "source": {
        "type": "url",
        "url": "https://platform.claude.com/docs/images/vision-example.jpg",
    },
}
```